**I sent back a result and got another tool call instead of an answer. Did I break something?**

*My script assumes exactly two requests: ask, then answer.*

Nothing is broken; the two-request assumption is the problem. In the Claude API, Claude uses your tool results to continue its response, and that continuation can call tools again.

Turn the script into a loop that checks `stop_reason` on every response. Whenever the value is `tool_use`, run each requested tool, append the response's `content` unchanged as an `assistant` message, add a `user` message with one `tool_result` per `tool_use` block, and send the request with the same `tools`. Other values are explained in the stop reason quick reference. Because Claude might call a tool again after a result marked `is_error`, limit how many retries the loop allows.